# Review notes: latency change to a Claude Opus 5.5 research agent

**Proposed change.** The author wants shorter runs. The patch adds a sentence to the system prompt saying that time matters, and it turns on this setting for the final turns of each conversation only:

```
speed: "fast"
```

**Comment 1: the time signal is half done.** The measured technique has two parts. One is telling the agent that time matters, for which the system prompt or the first `user` message both work. The other is showing the elapsed time on every request, and the patch omits it. Please add the clock.

**Comment 2: no quality check is attached.** On the median DRACO research task, Anthropic's single Claude Opus 5.5 agent at `medium` effort took 47% less time and cost 60% less with both changes, and its average score fell 4.1 points. Other workloads saved less time: 14% on HLE and 7% on an internal physics set, whose score dropped 3.0 points. We need scores from our own tasks before merging.

**Comment 3: the late speed switch misses the cache.** That setting enables fast mode, offered on Claude Opus 5.5 and Claude Fable 5.2. It raises output tokens per second by up to 2.5x and doubles the standard token prices. Changing speed in the middle of a conversation misses the prompt cache, so pick one speed for the whole conversation.

**Comment 4: include `low` effort in the evaluation.** In Anthropic's runs it beat the time signals on both time and cost saved, with a larger score loss. Seeing both results lets us choose how much score to trade.